**Q: My Python app runs a Claude agent, and I want a live "3 of 7 done" panel rather than a scrolling log. How should I structure it?**

Keep state in a small class. With the Python Agent SDK (`claude_agent_sdk`), a `TaskTracker` holds a dict of tasks keyed by task ID and redraws a progress summary every time a task is added, updated or deleted. That shape suits an application that maintains a progress display instead of logging each event.

```python
class TaskTracker:
    def __init__(self):
        self.tasks: dict[str, dict] = {}
        self.pending_creates: dict[str, dict] = {}
```

Feed it the `TaskCreate` and `TaskUpdate` tool calls from the message stream, plus the `TaskCreate` results that carry each new ID. The session needs the task-tracking tools. On models that lack them by default, set `CLAUDE_CODE_ENABLE_TODO_TOOLS` to `"1"` in the `env` option.